**Self-test: per-customer access tokens in Claude Platform Linked billing**

Linked billing belongs to Claude Platform OAuth, a Beta Service that can change and might not suit production use. Each linked customer has an OAuth access token that bills only them. Decide whether each statement is true or false.

**1. Every Linked billing operator has to call Claude with customer access tokens.**
False. If all customer-billing requests come from your own back end, you bill customers as your operator service account and need no per-customer credential.

**2. The tokens come from the code exchange at link time.**
True. The same exchange returns a connection ID. A connection is the record tying the customer's Claude organization to one of your user profiles.

**3. A customer's token can count tokens and call the Models endpoints.**
True. It works on `/v1/messages/count_tokens` and the Models endpoints, along with `/v1/messages` and `/v1/chat/completions`. It works nowhere else.

**4. A request that uses billable code execution can go out with the customer's token so that the customer pays.**
False. Such requests can't bill a customer. Send them as your operator service account, like every request you pay for and every request to another endpoint.

**5. Setting `ANTHROPIC_AUTH_TOKEN` for the `ant` CLI is enough, even with `ANTHROPIC_API_KEY` set.**
False. The CLI sends the key instead, as does an Anthropic SDK client that reads the token from `ANTHROPIC_AUTH_TOKEN`, and Anthropic can bill you. Unset the key.

**6. Passing a null token to the Anthropic SDK reliably produces an error.**
False. The SDK might use your own credential instead and bill you, so halt before building the client when your lookup finds nothing.